A facilities manager at a hotel chain wants software that can work out why energy bills spiked at one property. She can't say in advance whether the answer lies in billing records, maintenance logs or something nobody has thought of, so she can't write out the steps.

Anthropic's guide "Building Effective AI Agents," in its chapter on common architecture patterns, describes this as the ground where a single-agent system excels. In such a system, one AI-powered agent works in a loop: it perceives its environment, decides what to do next and acts toward a goal. The guide says single agents suit open-ended problems where the path forward isn't clear from the start. The solution can't be predetermined because nobody knows how many steps it will take or which obstacles will turn up along the way.